**Worked example: where the tokens go with extended thinking on Claude Sonnet 5.5**

The Claude Cookbook's extended thinking notebook asks Claude Sonnet 5.5 to list every valid way to schedule five talks under five constraints. A request of this kind in the Python SDK turns on adaptive thinking (the model chooses how much to reason), asks for a summary of that reasoning, and sets an effort level:

```python
response = client.messages.create(
    model="claude-sonnet-5-5",
    max_tokens=16000,
    thinking={"type": "adaptive", "display": "summarized"},
    output_config={"effort": "high"},
    messages=messages,
)
```

Sending the puzzle at four effort levels gave these results:

| Effort | `response.usage.output_tokens` | Thinking summary |
|---|---|---|
| `"low"` | 1043 | 0 characters |
| `"medium"` | 794 | 0 characters |
| `"high"` | 1150 | 423 characters |
| `"xhigh"` | 1332 | 813 characters |

The zeros in the first two rows fit how Claude Sonnet 5.5 behaves at lower effort: it may skip thinking when it sees no need, leaving the response without a `thinking` block.

The middle column is the one tied to billing. It counts the complete thinking together with the answer, and thinking tokens are priced as output tokens. The short summary is not what you pay for. A separate `"xhigh"` run used 1595 output tokens, of which roughly 1077 were estimated to be thinking, while the summary was only 457 characters long.

Thinking also draws on `max_tokens`, the context window and rate limits. Here, 102 input tokens plus a `max_tokens` of 16000 makes 16102, a total that must fit in the context window. Keep `max_tokens` generous, and stream the response when it is very large.